The recorder that Priya wrote for a library's catalog system logs each click as two bare numbers, and nobody reviewing a recording can tell which button was pressed.

Anthropic's article "Best practices for computer and browser use with Claude" (May 13, 2026) recommends two additions for every click in a demonstration recorded for Claude. One is a human-readable description, generated from aria-labels, text content, or a quick Claude call. The other is a visual marker drawn on the screenshot at the click position. Its sample handler builds a `WorkflowStep`, the record of one captured action, and then attaches the annotated screenshot:

```python
def on_click(event):
    step = WorkflowStep(
        action="click",
        selector=generate_selector(event.target),
        coordinates={"x": event.client_x, "y": event.client_y},
        url=current_url(),
        description=generate_description(event.target),
        timestamp=now(),
        viewport_dimensions=get_viewport_size(),
    )
    # Annotate screenshot with a circle at the click position
    screenshot = capture_screenshot()
    step.screenshot = annotate_with_circle(screenshot, event.client_x, event.client_y)
    workflow_steps.append(step)
```